Reading through agent transcripts for a concert-ticketing site, a developer spots a pattern: edits, a confident "done", and no test or build output anywhere between them. The coding agent runs Claude Sonnet 5.5 at `low` effort to keep costs down.

Claude Sonnet 5.5 generally checks agentic coding work before it reports completion. At `low` effort, however, it sometimes skips any check that exercises the change; one example is passing over the project's tests because dependencies aren't installed.

Missing test or build output is the cue to add a verification paragraph to the system prompt. It should require a real check before a change is reported done, have the model install missing declared dependencies with the project's own package manager, and have it name any check it couldn't run. At `low` effort, such a paragraph makes skipped or superficial checks rare. Cost per task rises slightly, and task quality shows no measurable change.